At most 250 Confluence pages can be requested with `limit` when listing pages through the v2 REST API, and `cursor` is also accepted. Putting `-` before a sort key (`id`, `created-date`, `modified-date` or `title`) gives descending order. Results can be narrowed by comma-separated `id` values, `space-id`, `title`, or a `status` of `current`, `archived`, `deleted` or `trashed`, and `body-format` picks the body's form. Anthropic's confluence-api skill (claude-tag-plugins) lists all of these as parameters of `GET /api/v2/pages`.

```
GET /api/v2/pages?status=archived&sort=-title
```